Claude Code installed without trouble on Ahmed's home computer, but on the office network the install on his company laptop fails with `unable to get local issuer certificate`. A colleague at the next desk sees `SELF_SIGNED_CERT_IN_CHAIN`.

Their company routes traffic through a proxy that performs TLS inspection, meaning it examines encrypted connections on their way through. Such proxies can break the Claude Code install with TLS errors, among them `unable to get local issuer certificate`, `unable to verify the first certificate` and `SELF_SIGNED_CERT_IN_CHAIN`.

The fix is to make the install download trust the proxy's CA, the certificate authority it uses. On macOS and Linux that means pointing the `CURL_CA_BUNDLE` and `NODE_EXTRA_CA_CERTS` environment variables at a PEM file with the proxy's root CA certificate. For the Windows PowerShell installer, the proxy's CA certificate belongs in the Windows certificate store. The IT team can help with either.